**Blank captions with no API error**

A museum's audio guide service, written in Java, takes the first block of each Claude API response and uses it as an exhibit caption. It ran with thinking off on Claude Sonnet 5.5. After a move to Claude Sonnet 5.6 with adaptive thinking, requests succeed but captions go missing.

Two behaviors of Claude Sonnet 5.6 matter here. A response can start with `thinking` blocks, so the first block may not be the caption. Thinking also counts toward `max_tokens`, so a limit sized for a short caption is now shared with the model's reasoning. The parameter is `maxTokens` in the Java and PHP SDKs and `MaxTokens` in C# and Go.

Because the API reports no error, the developer has to change the Java code itself. It should account for leading `thinking` blocks when finding the answer, and `maxTokens` should be reviewed with thinking in mind.